When a coding assistant with a long system prompt and many tool definitions has just started up, nothing is in its prompt cache yet, so the opening user request is a cache miss and carries a latency penalty. Loading that shared content into the cache before any user triggers a real request can reduce the penalty and lower time-to-first-token (TTFT). On the Claude API, this technique for latency-sensitive applications is called cache pre-warming.